CSV files keep two growth skills in Anthropic's Small Business plugin working when no tool is connected. A sales CSV is the fallback for `content-strategy`, whose connected path opens with either QuickBooks or PayPal and can add Shopify or Square. CSV exports serve the same role for the skill whose connected path needs HubSpot together with one revenue source and can also draw on Mailchimp, PayPal, Shopify, Square, Stripe and TikTok Ads. That second skill is `growth-pulse`.